**Replacing regular expressions over error text**

Yuki's Agent SDK application resumes Claude Code sessions bound to git worktrees, separate working directories that isolate edits. To choose between retrying and alerting a person, she searches the error string with regular expressions.

Claude Code offers a field for this. In stream-json output (`--output-format stream-json`), the `result` message for a refused resume includes `startup_failure_reason`:

| Value | Error it accompanies |
| :- | :- |
| `worktree_unverified` | `could not verify worktree` |
| `worktree_resume_refused` | `cannot resume into worktree` and `The worktree binding is kept` |

Yuki can branch on the value. She retries on `worktree_unverified`, since verification failures are usually transient, and alerts on `worktree_resume_refused`. That second value covers two errors, one that clears the session's binding to its worktree and one that keeps it, so she forwards the `errors` text too.

Before Claude Code v2.1.274, the result carried no `startup_failure_reason` field, so installations older than that still need her text matching.